A single underline above subtotals and a double underline below final totals are among the layout details checked before an Excel data pack is delivered. The others include frozen panes on headers, bold left-aligned header text, right-aligned numbers, a 2-space indent for sub-items, a font that stays consistent across the workbook and minimal borders that serve only structure. They appear under "Formatting - Professional Standards" in the final delivery checklist of the datapack-builder skill, part of the investment-banking plugin in Anthropic's financial-services repository on GitHub.